**Q: My understanding is that the Claude Security action only comments on a pull request and never approves it. Is that so, and what is the odd last step for?**

That is so. Each scan by the Claude Security plugin's GitHub Action posts one comment review, never an approval or a request for changes. The line under the review's heading says whether the check passes, and why. Each scan also uploads a small artifact as its receipt.

The final step must be kept as it is, because without it "Re-run all jobs" posts the comments again:

```yaml
- name: Receipt ${{ steps.claude-security.outputs.receipt }}
  if: always()
  run: "true"
```